**Field reference: four supporting options in Anthropic Sandbox Runtime**

Beyond its network and filesystem lists, Anthropic Sandbox Runtime (srt) has smaller options that help the sandbox fit developer tools. The entries below are organized by the tool or situation involved.

**Git and working trees owned by another user.** `git.safeDirectories` names the directories that git should treat as `safe.directory` within the sandbox, for example the top level of the repository when a command is run from one of its subdirectories. The values reach git through `GIT_CONFIG_*` environment variables. Listing a directory here gives no write access to it.

**Java programs.** On macOS and Linux, a JVM agent called `srt-proxy-agent.jar` is injected via `JAVA_TOOL_OPTIONS`. `javaAgentJarPath` holds the absolute path to that jar. After a normal npm install the option is unnecessary, because the jar is found under `vendor/java-proxy-agent/`; it exists for consumers that bundle sandbox-runtime and ship the jar separately.

**Ripgrep.** On Linux only, the `ripgrep` option tells srt how to invoke ripgrep for the deny-path scan. Left unset, it equals `{ "command": "rg" }`. Entries in `args` come before srt's own arguments, and `argv0` overrides `argv[0]` when the program is a multicall binary.

**Violations and Docker.** `ignoreViolations` is an object whose keys are command patterns and whose values are arrays of paths; violations at those paths are ignored for those commands. For Docker environments, the boolean `enableWeakerNestedSandbox` turns on a weaker sandbox mode, and it is false unless set.